The Seo Pop plugin covers nine areas of SEO (search engine optimization) and AI search work, according to its Claude marketplace listing. They are site audits, keywords, backlinks, competitors, rank tracking, content briefs, mentions in ChatGPT, Gemini and Perplexity, Business Profile, and Maps rank grids. The three AI products named for mentions are ChatGPT, Gemini and Perplexity.